**`serverTimeoutMinutes`, `ServerTimeoutMinutes`, `server_timeout_minutes`: off limits in batches**

`server_timeout_minutes` is written `serverTimeoutMinutes` in the Java and PHP SDKs and `ServerTimeoutMinutes` in C# and Go. Under any spelling, a Claude Message Batch request that enables Resumable Messages (beta) can't set it, so the default server timeout is the one in play. Reaching that default doesn't always stop the request, which might keep running. Should it pause, it's resumed with its token like any other pause.